**Is every Claude Tag Bundle editable through the API?**

*We'd like our pipeline to own all Bundle contents so that nobody has to open the web app. Any exceptions?*

Yes, so the pipeline can't cover everything. Certain Bundles can't be changed by the Claude Tag API (beta, Claude Enterprise organizations only), and their contents have to be edited in claude.ai. The Claude Tag Bundle rules and limits reference says which ones those are.

More generally, the API can change parts of a Bundle, which is a named set of access for Claude in Slack: its instructions, GitHub repositories, plugins, credentials, and allowed and blocked domains. Organization owners and Claude Tag admins can create Bundles in claude.ai, and deleting one is possible only there.